**Which price did this request use?**

Ibrahim, a cloud engineer, routes his Claude apps gateway to an Amazon Bedrock application-inference-profile ARN, a string with no model name in it. He wonders how the gateway's spend meter prices those requests.

The meter picks rates in this order:

1. A matching `pricing.overrides` row for the upstream that served the request (v2.1.227 or later).
2. List price for the upstream model ID, the string sent to the provider, when the Claude Code cost table recognizes it. The table accepts Anthropic, Amazon Bedrock, Google Cloud's Agent Platform, and Microsoft Foundry ID forms.
3. List price for the `models[].id` mapped to that upstream ID, for strings without a model name, such as his ARN or a Microsoft Foundry deployment name (v2.1.218 or later).
4. The unknown-model tier of $5/$25 per million input/output tokens.

With no override, his mapped `models[].id` sets the price.